While chatting with Claude Code in a test VM, Viktor asked it to launch a second `claude` for a cleanup job, putting the variable that skips dangerous-delete prompts right on the command line. The inner run still refused to remove its working directory.

`CLAUDE_CODE_EVEN_MORE_DANGEROUSLY_SKIP_PERMISSIONS` has no effect on a `claude` that starts inside another session, whether through that session's Bash tool or a hook, and supplying it on the command line changes nothing. Viktor should start it from his own shell:

```bash
export CLAUDE_CODE_EVEN_MORE_DANGEROUSLY_SKIP_PERMISSIONS=1
claude --permission-mode bypassPermissions
```

This nested-session limit must not be treated as a security boundary. The variable needs Claude Code v2.1.311 or later and lets Bash `rm` and `rmdir` on critical paths, including `rm -rf ~`, run unasked, so it is for isolated environments he can afford to lose.